Months ago, while testing something unrelated, Dmitri added a line to his shell profile that turned off Claude Code's reuse of earlier prompt content. He forgot about it, and every session he started afterwards inherited the setting.

The line set one of the `DISABLE_PROMPT_CACHING*` environment variables, where the asterisk stands for any variable whose name begins with `DISABLE_PROMPT_CACHING`. Claude Code 2.1.108 (April 14, 2026) added a warning at startup that appeared when prompt caching was disabled through these variables. After updating, Dmitri saw the warning as soon as he launched Claude Code.

To act on it, he searched his environment and shell profile for names starting with `DISABLE_PROMPT_CACHING` and removed the leftover line. He could confirm that his installed version was 2.1.108 or later with:

```
claude --version
```